A wiki page at a fleet-tracking company gives one recipe for connecting any cloud account to Anthropic: open the portal, pick the accounts list, click start. A new hire is about to follow it for an AWS account that the company wants covered by zero data retention (ZDR).

The recipe has an exception. Platforms that send user profile IDs (per-customer identifiers) to Claude on Amazon Bedrock link their AWS accounts, and the usual starting point is **Linked accounts** in Anthropic's Verification Portal. An AWS account that should get ZDR or Enterprise Frontier Safeguards doesn't use that route. Its link always starts from AWS, and the Anthropic account team explains how.

Asking before clicking matters, because the company can't unlink an account itself and linking can end access Anthropic already gave it.